A furniture maker's internal tool takes mixed requests. One person asks which glue suits teak. Another wants a full cut list for a cabinet run. A third files a website issue that needs a pull request (PR). The developer has to choose how each agent session starts.

Claude Managed Agents (beta) offers a simple test: is the session's job one deliverable? If it yields an artifact, report, PR or dataset, it starts with `user.define_outcome`, an event that pairs a task with a rubric so a grader can drive revisions. The cut list qualifies. So does the website fix, because a request that becomes its own deliverable, such as a PR per issue, still gets an outcome in its session.

The glue question fails the test. A reply or short answer gets no outcome and is sent as a plain `user.message`.